**Pass or fail? My cache regression check received `{"cache_miss_reason": null}`.**

Neither: record it as inconclusive. Cache diagnostics on the Claude API compares your request with the one named in `diagnostics.previous_message_id`, and that comparison can still be running at the moment the response is serialized. This can happen when the response starts very quickly. The API then returns a `diagnostics` object whose `cache_miss_reason` is `null`.

That value tells you nothing about whether the model, system prompt, tools or messages changed. It's also distinct from a plain `"diagnostics": null`. Carry on with the conversation, pass this response's `id` forward as usual, and look at the diagnostics on the following turn.